`param.Null[T]()` and `param.NullStruct[T]()` are the Anthropic Go SDK functions for putting JSON `null` in a Claude API request. The first stands in for a `param.Opt[T]`, the type of most optional primitive fields. The second stands in for a struct of type `T`. A companion function, `param.IsNull`, returns true for a field set by either one. In this example, `p` is an illustrative params struct:

```go
p.Name = param.Null[string]()       // 'null' instead of string
p.Point = param.NullStruct[Point]() // 'null' instead of struct

param.IsNull(p.Name)  // true
param.IsNull(p.Point) // true
```